**Q: In tfcompat, the breaking-change tool in anthropics/terraform-provider-anthropic, does a "finding" just mean the new provider threw an error?**

No, errors are only part of it. `tfcompat` has Terraform validate and plan the same generated workspaces under a provider built from checkout OLD and one built from checkout NEW, and it ranks outcomes from worst to best as error > replace > update > no-op. A finding is any workspace where NEW's outcome ranks worse than OLD's. If OLD plans a no-op and NEW plans an update, that counts, even though nothing errored. A workspace is also a finding when the two plans differ in a value that was known in OLD's plan.